Editing `installed_plugins.json` by hand is the last resort when Claude Code says the file holds a record under a plugin id that this version cannot read. Deleting the record manually, followed by a restart of Claude Code or `/reload-plugins`, is for cases where the two earlier options failed. The second option, meant for people who can't update, is uninstalling the named plugin with whichever Claude Code version wrote the record. Ahead of both comes updating Claude Code itself, using `claude update`.